**Risk register: invoice-entry agent, Claude Mythos 5.2 on Amazon Bedrock**

The agent reads invoices and types their contents into a web form. Each entry below applies equally to Claude Fable 5.2.

**R1. The team reads the wrong feature list.** Amazon Bedrock serves Claude Mythos 5.2 solely on the `bedrock-runtime` endpoint, so a "Yes" for Bedrock as a whole does not settle the model's support. *Mitigation:* review the endpoint's own page, which lists the features it lacks. Automatic caching is handled differently and follows Anthropic's platform availability table.

**R2. The browser connection relies on undocumented helpers.** The SDKs have classes that link browser use or computer use to a browser or desktop that you run. Anthropic's docs do not list Claude Mythos 5.2 on Bedrock for them. *Mitigation:* remove these classes from the design.

**R3. The tool set changes partway through a conversation.** The draft swaps in submission tools after the review step. Mid-conversation tool changes are likewise unlisted for this model on Bedrock. *Mitigation:* redesign the flow so that it never needs the swap.

**R4. Request sizing uses token counting.** Token counting is GA on Bedrock in general, but for Claude Mythos 5.2 there it is unconfirmed. Claude feature availability has four statuses: GA, beta, not supported and unconfirmed. Unconfirmed means that the feature had been verified neither as working nor as unsupported when the status was recorded. *Mitigation:* log the item as an open question rather than as a known gap, and keep the launch independent of the answer.